Individual users who want Claude.ai to check the quality of their single-cell RNA-seq data can upload a skill themselves. The route runs from skills in Claude to Add and then to the upload option, where they pick the ZIP file they downloaded for single-cell-rna-qc. When skills or Add doesn't appear, they confirm that "Code execution" is on in Settings, or contact their team admin if they are on a Team or Enterprise plan.